**Q: I was reading about Headstart, the AI-native dev shop that uses Claude, and I have it in my head that an engineer started it in late 2022. Am I remembering that right?**

You are. Nicole Hedley, an experienced engineer, founded Headstart in December 2022. Anthropic's case study on the company says she saw an opportunity to radically accelerate software development with AI, having recognized that traditional development incentives and timelines didn't align with new AI capabilities. Headstart's work is helping companies implement AI effectively so that their development process moves faster. Hedley described the early days this way: "I started it by taking on projects I knew I could complete. And then all of a sudden, I could complete a lot more."